"More purchases under a $30 CPA" is the kind of goal an advertiser can state in a conversation and have turned into campaigns, ad sets and ads. That example comes from the Claude marketplace listing for Adspirer Social Ads, whose stated approach is to "Create campaigns through conversation, not dashboards." After producing the structure for Meta Ads or TikTok Ads, Adspirer Social Ads keeps working once the campaigns have launched.